**Lab notebook: three 400 responses in one afternoon**

I was creating a Claude Managed Agents agent (beta header `managed-agents-2026-04-01`) with the Python SDK and wanted to limit its `web_fetch` tool. Each attempt changed only the `web_fetch` entry in the `configs` list of `agent_toolset_20260401`, and each failure was a 400 `invalid_request_error`.

*Attempt 1.*

```python
{"name": "web_fetch",
 "allowed_domains": ["arxiv.org"],
 "blocked_domains": ["ads.example.com"]}
```

The message included `Only one of allowed_domains or blocked_domains may be set.` An entry chooses one kind of list: `allowed_domains` names the only hosts the tool can reach, and `blocked_domains` names hosts it cannot reach.

*Attempt 2.* To test without limits, I dropped the blocklist and emptied the allowlist.

```python
{"name": "web_fetch", "allowed_domains": []}
```

This time the message included `allowed_domains: Empty list of domains is ambiguous. Provide at least one domain or null.` A list needs at least 1 domain and at most 64, each 1 to 255 characters long and none repeated. Leaving the field out, or sending `null`, is how to ask for no restriction.

*Attempt 3.* I pasted a numeric address.

```python
{"name": "web_fetch", "allowed_domains": ["127.1", "arxiv.org"]}
```

The response read `allowed_domains.0: IP addresses are not supported; provide a plain hostname like "example.com"`. The prefix gives the list and a position counted from zero, so `.0` meant my first entry. IPv4, IPv6, bracketed addresses and numeric shorthand all fail. So do single-label names like `intranet`, the name `localhost`, and hosts that end in `.localhost`, `.local`, `.internal`, `.localdomain` or `.invalid`. These bans hold for `blocked_domains` as well as `allowed_domains`.

*Final entry.*

```python
{"name": "web_fetch", "allowed_domains": ["arxiv.org"]}
```